Payroll-prep, a skill in Anthropic's small-business plugin, comes with five reference files. `reference/timesheet_intake.md` covers the Gusto pull, spreadsheet upload, and roster and period setup. `reference/anomaly_rules.md` lists every check, its threshold, and how it is worded. `reference/run_sheet_format.md` defines the run sheet layout and the totals block. `reference/books_sync.md` describes journal entry structure and job-cost allocation. `reference/gotchas.md` collects the mistakes that shortchange a person or double-pay a period.